As an ISO 8601 date, `review_date` states the UTC day on which a Security posture attestation is due to end. It appears on `org_security_control_attestation_updated` activities in the Activity Feed of Anthropic's Compliance API. The field announces the end date, but the arrival of that day is not reliably reported: only some end dates get an activity, so an integration should not wait for one.